The Claude Code issue tracker at https://github.com/anthropics/claude-code/issues is the place to report something in Claude Code that doesn't work with a screen reader, a magnifier or a terminal. Open an issue there and mention the assistive technology in the title. A problem that occurs with NVDA, for instance, gets a title containing "NVDA", and one that occurs with VoiceOver gets a title containing "VoiceOver".